# Bringing Claude back to a muted Slack thread

If Claude has gone quiet in one Slack thread, look for a notice starting with `:mute: Claude is muted in this thread`. Claude Tag posts it when someone selects thumbs-down under a reply from Claude, an action that mutes the thread; the session itself isn't stuck. There are two ways to undo the mute from inside the thread: an @-mention of Claude, or the command `@Claude !unmute`.